**Q: Checking my memory: du Pont has 13 factors, while Polaroid and Sleekcraft have 8 each. Is that what Anthropic's clearance skill lists, and which courts go with which?**

Those counts match. The `/ip-legal:clearance` skill in the claude-for-legal repository cites these US tests for likelihood of confusion between trademarks:

- **TTAB and Federal Circuit:** *In re E. I. du Pont de Nemours & Co.*, 476 F.2d 1357 (C.C.P.A. 1973), 13 factors.
- **Second Circuit:** *Polaroid Corp. v. Polarad Electronics Corp.*, 287 F.2d 492 (2d Cir. 1961), 8 factors.
- **Ninth Circuit:** *AMF Inc. v. Sleekcraft Boats*, 599 F.2d 341 (9th Cir. 1979), 8 factors.

The relevant circuit's test determines which factors Claude walks through, and the skill instructs it to cite the test that applies.